For a report of the rate limits set at the organization level, the Claude Admin API provides a list that can be requested from the shell:

```bash
ant beta:organization:rate-limits list
```

This list is paginated, so page through it like other list endpoints and do not assume that one response holds everything. Over HTTP the request is `GET /v1/organizations/rate_limits`. Python SDK releases from August 26, 2026 on express it as `client.beta.organization.rate_limits.list(model=..., group_type=...)`.